`callTool`, the function you write to execute custom tools in the Claude Managed Agents reference custom tool loop (TypeScript, beta sessions API), can be invoked again for a call it already started. The loop derives call state from the session's events so that it can restart. If the client process dies while a tool is running, the restarted loop runs that tool again. Write each custom tool so that repeating it is safe, for example by checking whether its work is already done before acting.